**Q: I'm setting up my first Managed Agents agent on Amazon Bedrock with the Anthropic Terraform provider. If I add the agent toolset and say nothing about enabling tools, they're switched on, right?**

Right. In the `anthropic_beta_bedrock_agent` resource, `tools.agent_toolset_20260401.default_config.enabled` is an optional Boolean that sets whether tools are enabled and available to Claude by default. It defaults to true if not specified.

Take care once you have set it, for example like this:

```terraform
tools = [{
  agent_toolset_20260401 = { default_config = { enabled = false } }
}]
```

Removing `enabled` from the configuration afterwards keeps the current value instead of returning it to true. Editing or moving the list entry can reset it, though.